A Function member who wants to look at lab test results securely, ask health questions, or get a nutrition plan while chatting with Claude can do all three through one integration. That integration depends on Claude's support for remote connectors and appears under the name "Function Health". People on Claude Pro, Max, or Ultra in the United States can use this Function integration.